**Q: Why do the k12-teacher-skills rubrics bother grading formatting, and what falls under it?**

Output/Formatting criteria, the O bucket in Anthropic's k12-teacher-skills rubrics, evaluate the artifact itself. They cover correct file structure, appropriate length, separation of teacher-facing from student-facing material, universal design features and teacher rationale notes. The repository's evals README gives the reason directly: these criteria exist because "a pedagogically strong lesson plan that is too long, confusingly formatted, or missing student materials has limited real-world utility." The other three buckets in the P/R/O/M framework are Pedagogy, Rigor and Model Scaffolding.